**Some steps in my agent's log have no reasoning at all**

*Hey all! My UI has a little "reasoning" panel for each step of a tool loop on `claude-opus-5-6`, with adaptive thinking switched on. Every so often a step shows up with nothing to put there. Did thinking get disabled somehow?*

Probably not. Under adaptive thinking on the Claude API, `claude-opus-5-6` can skip the thinking block when the next step is obvious. If a response does have a thinking block, that block comes first, but your code can't count on it being there. Check each block's type instead of reading a fixed position, and let the panel stay empty. In Python:

```python
for block in response.content:
    match block.type:
        case "thinking" if block.thinking:
            print(f"[thinking] {block.thinking}")
```